**Version pinning for local MCP servers**

Version pinning means installing a local Model Context Protocol (MCP) server at one specific version and not at `latest`. The pin stops a compromised future release from reaching your machine through an auto-update. It also carries a cost: when a security advisory lands for the version you pinned, the pin is the thing that keeps you vulnerable. Pinning therefore has to be paired with a deliberate habit of updating, so that you move to a new version on purpose when one is needed.